Signups for Tomás's language-learning app fell sharply on a Thursday, and he wonders whether a tool made for routine reporting can also help with a one-off scare.

The metrics-review skill in Anthropic's Product Management plugin (GitHub repository anthropics/knowledge-work-plugins) covers both. Its description lists four situations in which to use it:

- running a weekly, monthly or quarterly metrics review
- investigating a sudden spike or drop
- comparing performance against targets
- turning raw numbers into a scorecard with recommended actions

Tomás's drop is the second case. He can run `/metrics-review` with signups as the metric focus, since the command takes a time period or metric focus as its argument. The same skill also fits his monthly review and his check of results against quarterly goals.